**Decision guide: does Liquid Skills match the task?**

A developer browsing the Claude marketplace can check a task against the stated scope of the Liquid Skills plugin with a few questions.

*Is the work on a Shopify theme?* The plugin's description ends with "for Shopify themes", so theme work is the setting that Liquid Skills describes for itself.

*Does the task involve accessibility?* WCAG accessibility patterns are one of the three things that the listing says Liquid Skills covers. WCAG stands for Web Content Accessibility Guidelines.

*Is the question about how theme code should be written?* Liquid Skills lists coding standards for CSS, JS (JavaScript) and HTML.

*Does the task depend on the basics of Liquid?* Liquid is the template language of Shopify themes, and Liquid language fundamentals are the first item in the plugin's description.

A yes to the first question, together with a yes to any of the other three, places the task within the coverage that the listing states for Liquid Skills. For example, a developer who is editing a Shopify theme's HTML and wants accessibility patterns for it touches two of the listed areas at once.

The plugin's marketplace page is claude.com/marketplace/plugins/liquid-skills, which also has a "View source" link for the plugin source.